**Worked example: a brand skill that Claude for PowerPoint skips**

Marcus built a custom skill, a package that teaches Claude his workflow, around his company's slide template. A skill built with a specific PowerPoint or Excel template lets Claude for PowerPoint or Claude for Excel load that template exactly into the file that is currently open. Marcus opens a deck, asks the add-in to "make slides on the launch," and gets slides without his template.

Skills enabled in Claude settings are available in the Microsoft 365 add-ins for Excel, PowerPoint, Word, and Outlook, and Claude normally applies a relevant one from a naturally worded request. Marcus works through the usual causes.

1. **Is it on?** He opens his skills list, which shows Anthropic's own skills and his uploaded custom skills, each with a short description, when it was enabled or uploaded, and an on/off switch. Claude can't use a disabled skill. His is on.
2. **Does the description say when to use it?** His reads only "Company stuff." The description field should clearly explain when the skill applies, so he rewrites it to mention presentations and brand formatting.
3. **Are the instructions clear and well-structured?** He reorganizes a long paragraph into ordered steps.
4. **Could the request be more explicit?** He tries: "Use my brand guidelines skill to create a presentation."

There is also a direct route. Typing / in the add-in sidebar displays the available skills, and he can select one from that list, the same way someone would pick /deck-check or /debug. With the skill applied, Claude for PowerPoint loads his template into the open deck.